Last year Sasha registered Claude Desktop with Google so that her research group could use Google Cloud's Agent Platform (formerly Vertex AI). The group is now moving to Claude Models on Google Cloud (Anthropic managed), the Claude API operated by Anthropic and billed through Google Cloud, and she plans to reuse the old client ID to save a step.

For in-app Google sign-in in Claude Desktop on 3P (the desktop app configured for third-party inference, version 19.28495.1 or later), she should create a new OAuth client. A new client keeps Claude Desktop from reusing an earlier sign-in that has broader access.

In the Google Cloud console, Sasha goes to **APIs & Services > Credentials**, clicks **Create credentials > OAuth client ID**, and selects **Desktop app** as the application type. She copies both the client ID and the client secret, since she enters both when configuring the app.